`GET /v1/organizations/plugins/{plugin_id}/shares`, the List Plugin Shares endpoint of the Claude Plugins API, applies to member-owned Plugins. It returns 404 when `plugin_id` identifies an organization-owned Plugin. The reason is that an organization-owned Plugin has installation settings instead of shares, which are the grants that a member-owned Plugin's owner gives to the organization, an RBAC Group or one member. Only Claude Enterprise organizations without HIPAA readiness enabled can use the Plugins API.